Lessons on the web search tool, the text edit tool, the batch tool and tools for structured data are part of Claude Academy's "Claude with Google Cloud's Vertex AI" course. Ahead of them come the basics: tool functions and their schemas, how to handle message blocks, how to send tool results, conversations with tools that span several turns, and working with more than one tool. The module that holds both groups is "Tool use with Claude".